**`CLAUDE_CODE_ENABLE_FEEDBACK_SURVEY_FOR_OTEL`**

`CLAUDE_CODE_ENABLE_FEEDBACK_SURVEY_FOR_OTEL` opts Claude Code's session quality survey ("How is Claude doing this session?") back in for organizations that block nonessential traffic but capture survey responses through their own OpenTelemetry collector.

```
CLAUDE_CODE_ENABLE_FEEDBACK_SURVEY_FOR_OTEL=1
```

With this set, ratings are logged to the configured collector only. The transcript-share follow-up, which asks whether Anthropic can look at the session transcript, remains disabled, and so does all other feedback traffic bound for Anthropic.